**Student-driven AI initiatives backed by Anthropic**

Anthropic supports AI initiatives that are driven by students, and it invites people to lead them. The Claude Community page states the offer as "Lead student-driven AI initiatives with support from Anthropic," under the broader heading of building and leading the community you want to see. The way to take up the offer is to join a Claude Campus Program.